A tram operator's developer is scripting service-disruption announcements, and her terminal commands must reach Claude through the company's Google Cloud setup. She wants to know the exact names to put in the project's shell file.

Anthropic's `ant` CLI targets Claude Models on Google Cloud (Anthropic managed) through two environment variables, one for the project and one for the workspace:

```sh
export ANTHROPIC_GOOGLE_CLOUD_PROJECT="<project>"
export ANTHROPIC_GOOGLE_CLOUD_WORKSPACE_ID="<workspace-id>"
ant auth status
```

The same values can be passed as the flags `--google-cloud-project` and `--google-cloud-workspace-id`. A browser sign-in with `ant auth login` doesn't apply on this platform. Other credentials can take precedence over the two settings: `ant` uses the first match in its order, and `ANTHROPIC_API_KEY`, `ANTHROPIC_AUTH_TOKEN`, a profile named by `--profile` or `ANTHROPIC_PROFILE`, and Workload Identity Federation variables all come earlier.